NetSuite SuiteCloud, a plugin on the Claude marketplace for developing NetSuite SuiteCloud solutions, is meant for two groups: SuiteCloud developers and SuiteApp teams. According to its marketplace listing, the plugin helps them produce code and project artifacts with three qualities, namely accuracy, security and maintainability. That description of the benefit is the listing's own claim about the plugin.